A compelling question, in the social studies guidance of Anthropic's `k12-lesson-plan-creation` skill, is a question that could anchor a multi-day unit. It must meet four tests: genuinely contestable (not a yes/no or factual lookup), civically or humanly resonant, answerable through historical evidence, and appropriate in complexity for the grade band. Claude is told to draft one if the teacher provides none. Examples run from "Why do people move to new places?" for K–2 to "Did Reconstruction succeed or fail — and for whom?" for 9–12.